The Python method `client.beta.dreams.create` takes `inputs`, a `model` and optional `instructions`, and creates a dream: a Claude Managed Agents job (research preview on the Claude API) that reorganizes a memory store using past sessions. The `inputs` list has a `memory_store` entry and a `sessions` entry. IDs of the returned dreams begin with `drm_`.

```python
dream = client.beta.dreams.create(
    inputs=[
        {"type": "memory_store", "memory_store_id": store_id},
        {"type": "sessions", "session_ids": [session_a, session_b]},
    ],
    model="claude-opus-5-6",
    instructions="Focus on coding-style preferences; ignore one-off debugging notes.",
)
print(dream.id)  # drm_01...
```